At a recycling hauler, the ops lead opens the admin page for Claude's link to the route planner and finds it oddly bare: no banner, and nothing about tokens for connecting.

Those absences are informative. A research preview MCP tunnel in claude.ai can be recognized by a **Beta** badge, a **Beta token**, or the lack of a **Connect tokens** section on its page in **Organization settings > Tunnels**. Any such tunnel calls for the research preview upgrade checks before an upgrade in Claude Enterprise.

The hauler's page has neither a **Connect tokens** section nor a banner, which points to a research preview tunnel in an organization without access to MCP tunnels. Research preview access doesn't carry over. The ops lead asks the Anthropic account team for access and then checks the page again to see which path applies. Meanwhile, the research preview tunnel keeps working.